Suppose an agent built on Claude Opus 5 with `thinking: {"type": "disabled"}` appears to call a tool, yet nothing executes, and the call is still sitting in the history on later turns. That pattern matches a tool call written into the response text. On the Claude API, calls that end up in text are never run, and they stay part of the conversation afterward. Claude Opus 5 can behave this way when its thinking is turned off.